The `input_required` status in Model Context Protocol (MCP) proposal SEP-1686 (Tasks, created 2025-10-20) marks a task that is waiting on additional input from the requestor, the party that started it. Once the receiver executing the task has all required responses, the task MAY transition out of `input_required`, typically back to `working`. If multiple related requests are pending, it SHOULD remain in `input_required` until all of them are resolved. SEP-1686 is a historical record of the experimental tasks feature in the `2025-11-25` specification, so later protocol changes are not reflected in it.